Anthropic Docs and Anthropic Help Center both received new names and addresses on September 16, 2025, when Anthropic unified its developer offerings under the Claude brand.

| Before | After |
|---|---|
| Anthropic Docs, docs.anthropic.com | Claude Docs, docs.claude.com |
| Anthropic Help Center, support.anthropic.com | Claude Help Center, support.claude.com |

The docs address changed again on November 19, 2025, with the launch of platform.claude.com/docs.